`TextBlock`, `ThinkingBlock` and `ToolUseBlock` are among the content block objects that can appear in `response.content`, the list that `client.messages.create` returns on its response in the Anthropic Python SDK. Since the list can mix several kinds of block, code reading a Claude API reply has to look at each block's `.type` first and read `.text` only after that check passes.

```python
for block in response.content:
    if block.type == "text":
        print(block.text)
```